**Q: People at our Claude Enterprise org use Claude Science plugins. Which product do the analytics APIs file that under?**

It depends on when the usage happened. In a change dated December 18, 2026, some Claude Science plugin use began counting under the `science` product instead of `chat`, `cowork`, or `chat_cowork_unified`. This applied to the Usage and Cost Analytics API and to the usage and cost reports of the Claude Enterprise Analytics API. Earlier usage didn't move and stays under its original product.

If your product filter lists any of those three values, add `science` to it. Expect `science` to bring in more than plugin use, because it also covers the Claude Science app.